**Contents of a skill registry entry (SEP-2640)**

A registry entry, in the illustrative host sketch of SEP-2640 (Model Context Protocol Skills Extension, created 2026-04-23), is the host application's record of one skill. It stores the skill's `name` and `description`, taken from the entry's `frontmatter`, along with the skill's origin. For a filesystem skill, the origin is the local directory. For a skill served over MCP, the origin is the identity of the server plus the resource URI of the skill's `SKILL.md` file.